Fatima maintains trace export for an education company. Its collector currently receives Claude API spans from five workspaces, and she needs to add a sixth. Her draft update sends only the new workspace's ID.

That would drop the other five. On an update to a Claude API telemetry destination (a registered OpenTelemetry endpoint), `workspace_ids` inside `workspaces` replaces the whole list. Fatima must send all six IDs. The five that stay on the list keep their entries and their `created_at` values.

Other updates behave as follows:

- An empty array empties the list.
- Leaving `workspace_ids` out while `type` stays the same leaves the list unchanged.
- Setting `type: "all"` empties the destination's workspace list, and the destination then covers every workspace of the organization.

If she ever switches to `all`, she should save her six IDs elsewhere, because the list won't hold them afterward.